Whether a participant can be given a study drug again after a toxicity clears, and when doing so is contraindicated, is a question the dose modification part of a protocol should answer. The same part should group supportive care into four categories: organ-specific strategies; immune-related management for immunotherapy (corticosteroid protocols, added immunosuppression); gastrointestinal support (antiemetics, antidiarrheals, nutrition); and hematologic support (G-CSF indications, transfusion thresholds). These are the Section 6.2 instructions Claude follows in the clinical-trial-protocol skill from Anthropic's anthropics/healthcare repository.